**Getting deeper reasoning out of Claude Sonnet 5.6**

*On my harder tickets I want the model to think longer. What's a good `budget_tokens` number for Sonnet 5.6?*

A token budget is the wrong control for this model. Setting `budget_tokens` by hand is extended thinking, the manual mode on earlier Claude models. Claude Sonnet 5.6 uses adaptive thinking, which means the model decides how much to think, and that mode is always on.

What you steer is the effort parameter, which controls thinking depth. On the Claude API it defaults to `medium` for Claude Sonnet 5.6, so that is the level your requests have been getting if you never set it. Adjust effort for the harder tickets, and keep in mind that thinking effort is one of the factors that determine actual latency.